**I just rebuilt a message thread from my history, and the very next turn returned `thread_already_continued`. Two failures in a row means abandon threading, right?**

Not for that code. In hand-written code for Claude Messages API message threads (beta `message-threads-2026-08-12`), both `thread_already_continued` and `thread_continue_in_flight` on a continue request are answered with a replay: send the full conversation from your own copy with `thread={"type": "create"}`. You do that even when the previous reply itself came from a replay. The rule you have in mind belongs to `thread_not_found`. That error also triggers a replay, but only if the last reply didn't come from one; directly after a replay, it makes the code stop using `thread` for that conversation.